**Q: Our MVP data doesn't support the direction we started with. What are the options short of scrapping everything?**

Anthropic's "The Founder's Playbook: Building an AI-Native Startup" treats such results as the system working rather than failure, because the MVP stage is designed to surface them before you over-invest in the wrong answer. It suggests using Claude to work through two possibilities.

One is alternative customer segments, since the right audience is often already in your data but underweighted. The other is adjusting the value proposition: a change to onboarding, messaging or core feature emphasis can potentially fix the problem without changing what you've built. The guide also says to stay open to a disconnect deep enough to require a more fundamental change.